**Reading a Claude latency results table, row by row**

Suppose a developer asks `/claude-api latency-optimize` to speed up a Claude ticket-drafting tool. She chooses "No extra cost" and "Allow a quality drop", and says nothing about slow outliers, deadlines or targets. The figures here are invented for illustration.

| Setup | Median time | Eval score | Cost per task |
|---|---|---|---|
| Current | 20 s | 90 | 100% |
| A: fewer output tokens | 17 s | 90 | 85% |
| B: lower effort | 13 s | 84 | 75% |
| C: pre-warming plus fewer output tokens | 15 s | 90 | 97% |

**The time column** shows the median because that is the assumption when nobody has raised outliers, a deadline or a target. For the same reason, no target line appears.

**Row B** scores below the current setup. It is listed only because she allowed a drop. Under the default, "No drop", it would still have been tested but not kept, because that level retains only changes that match or beat today's eval score within ordinary run-to-run noise.

**Row C** includes pre-warming, a lever that costs money, and still fits "No extra cost". That limit is applied to the total per task and not to each change, so the saving from shorter outputs may pay for the lever. The pairing qualifies because its measured total of 97% is inside the limit and quality held. Had the measured total gone over, or quality not held, the pairing would not count, and the lever would be described with its price.

**The choice** stays with the developer: each faster option's score and time sit beside the current row, and she selects what to apply.